Tracy AI Interviewer, Qode's AI interviewer in the Claude marketplace, gives the host (the person setting up the interview) two ways to reach participants. The host can invite them by email, or can turn on a public link that may be posted anywhere. Before sending anything, Tracy AI Interviewer shows a preview of who will receive what, and it acts only after the host confirms.